Speed and precision favor a direct integration over navigating through a screen, according to Anthropic, and that explains the sequence Claude follows in Claude Cowork. Direct interaction with the screen, called computer use and offered in research preview, comes last. Before it, Claude tries the person's plugins and integrations, and then turns to the browser if the task requires it.